**The `description` of a Claude plugin skill**

The `description` field in the frontmatter of a skill's `SKILL.md` file is what Claude uses to decide when to load that skill from a Claude plugin. For that reason it should be written as the situations a user would be in. This one says what the skill does and then lists the moments that call for it:

```markdown
---
name: file-expense
description: File an expense report. Use when the user mentions a receipt, reimbursement, or expense, or asks to submit spending for approval.
---
```